**The hidden-comment refusal and retries**

The hidden-comment refusal occurs when the Security posture page in claude.ai declines to save an attestation that holds a comment the organization cannot see. A reload does not end this refusal, and it can apply to every member who can attest, an Owner included. Trying again carries a risk: in some cases the page does not refuse the save, and saving the attestation again can then delete the comment without showing it first. Contact the Anthropic account team instead.